# Decision Guide: Enforcement with the `ip-legal` Plugin

This guide matches enforcement situations to skills in the IP Counsel Plugin (`ip-legal`) from Anthropic's claude-for-legal repository. Each output is a draft that a lawyer reviews.

**You have spotted an apparent infringement and don't know how hard to respond.** Use infringement-triage. It chooses one of four responses, running from mildest to strongest:

1. Ignore it.
2. Send a soft letter.
3. Send a cease-and-desist letter (C&D).
4. File.

**You need a C&D, or one has arrived.** Use cease-desist, which either drafts a letter or triages one. Before anything is sent, the letter is routed through the practice's approval matrix, which records who approves each letter type.

**The matter involves a DMCA copyright takedown.** Use takedown. It covers three tasks: a DMCA notice, a response to a takedown you received, or a counter-notice.

**The analysis relies on case law.** Connect a case-law tool. With one in place, infringement-triage and the trademark clearance skill verify precedent and check whether a cited case is still good law.

**You must decide which citations to check first.** Read the tags. A citation retrieved through the CourtListener or Descrybe research connectors carries its source and can be traced back. One that came from the model's knowledge or from web search is marked `[verify]` or `[verify-pinpoint]`, and it should be checked against a primary source before anyone relies on it.

**Your team keeps records in Google Drive or Slack.** Once either is connected, C&D templates, enforcement-log updates and portfolio exports route through the channel you designated.